**Q: I bill several clients the same amount each month and I'm tired of doing it by hand. Can Invoices & Payments for GoHighLevel automate that, and can I turn it off later?**

Yes on both counts. The `set-recurring-invoices` skill in this MakeBox plugin for Claude sets up an invoice that GoHighLevel sends by itself every week, month or year, so monthly billing is one of the available schedules. The same skill lists the recurring invoices that already exist and can stop one. Its description says that each of these happens after approval. Words such as recurring or repeating in a request are among the cues that the description gives for using it.